**Two Search Console skills compared**

The AEO & AI Overview Optimizer plugin by Automations.app, available in the Claude plugin marketplace, includes two skills whose descriptions name Search Console generative AI data. They serve different purposes.

| | `aio-aggregation-reconciliation` | `aio-insights-query-opportunity` |
|---|---|---|
| Task | Reconcile totals that do not match | Prioritize editorial opportunities |
| Data involved | Search Console generative AI chart, page, country, device and date totals | Supplied Search Console Insights generative AI query groups and impression-share buckets, together with business relevance |
| Stated discipline | Makes canonical, aggregation, row-limit and date scope explicit | Does not invent exact search volumes |

The reconciliation skill is for measurement disputes. When a chart total and a page, country, device or date total disagree, `aio-aggregation-reconciliation` spells out the canonical scope, the aggregation, the row limit and the date scope so that the figures can be reconciled.

The opportunity skill is for planning. It weighs query groups and impression-share buckets from Search Console Insights alongside business relevance to decide which editorial opportunities come first. Its description says that this data is supplied to it, and that it does its ranking without making up exact search volumes.

Both skills belong to a plugin whose listing says it offers written guidance only and contains no built-in network client or telemetry. That statement is the listing's own claim about the plugin as a whole.